**Recognizing text editor calls in `tool_use` blocks**

An application that looks for calls to the `text_editor_20250429` tool in Claude's beta Messages API (`POST /v1/messages`) matches on the tool's name. The name given in the tool definition is how the model refers to the tool when calling it and how the tool shows up in a `tool_use` block. For this version of the text editor, that name is `"str_replace_based_edit_tool"`.

```json
{
  "name": "str_replace_based_edit_tool",
  "type": "text_editor_20250429"
}
```